Product managers keep asking an in-house attorney whether a given AI idea is allowed, and she keeps answering from memory. She wants one place that records what is permitted, on what terms, and what is off the table.

Anthropic's `ai-governance-legal` plugin (claude-for-legal repository) gives her the use case registry, a table in the practice profile that the cold-start-interview skill extracts from her interview and that she extends as new use cases arise. Its header reads:

```markdown
| Use case | Approved | Conditions / Requirements | Never — reason |
```

The template's example rows are placeholders only: resume screening AI and AI-drafted legal documents appear as "Conditional", and emotion/sentiment detection for HR appears as "Never". Beneath the table, a separate "Red lines" list holds the "automatic nos, regardless of framing", each paired with its reason.